An email left unanswered for more than 3 days is the threshold at which a lead gets a follow-up draft in Anthropic's Small Business plugin. The message is kept short: a subject line of `Re: {thread subject}`, a greeting by first name, one sentence pointing back to the earlier conversation, one sentence offering a clear next step or question, and a sign-off. Writing these drafts is the fourth step of the `call-list` skill, which prepares an owner's daily calls.